Rafael administers Claude for a consulting firm where developers have one kind of seat and everyone else has another. While drafting next year's budget, he copies the same two-tier arrangement forward and assumes that it will continue.

He should check **Organization settings > Members** first. Some existing usage-based Claude Enterprise organizations have two seat types, named **Chat** and **Chat + Claude Code**. If Rafael sees those names there, his current seat types and pricing remain in place until the firm's next contract renewal. The billing model can't be continued past that renewal. His budget can keep the two seat types up to the renewal date, and for the period after it he should plan for the single Enterprise seat, to which the plan transitions automatically.